The operations team behind a hotel booking site has scripts that call Claude Platform's Admin API with an admin key in the `x-api-key` header. A developer copies one and points it at the endpoint that lists service accounts, the non-human identities that federated tokens act as. The copied approach doesn't get him in.

The Workload Identity Federation (WIF) federation and service-account endpoints do not accept Admin API keys, so the `x-api-key` pattern shown for the rest of the Admin API does not apply. They take an OAuth bearer token with the `org:admin` scope. As an admin, he can obtain one with the latest `ant` CLI, in a shell kept for administration:

```bash
unset ANTHROPIC_API_KEY
ant auth login --profile admin --admin
export ANTHROPIC_AUTH_TOKEN=$(ant auth print-credentials \
  --profile admin --access-token)
```

This sign-in also makes `admin` the CLI's active profile for his other shells until he switches back.